**The shortest path to a first test run**

Before pitching the idea to her manager, a developer at a cinema chain wants proof that Claude can work on the showtime-import scripts as a hosted coding helper. Claude Managed Agents needs two calls once an environment exists: create the agent, then start a session (one run of it).

```python
import anthropic

client = anthropic.Anthropic()

agent = client.beta.agents.create(
    name="Coding Assistant",
    model="claude-opus-5-6",
    tools=[
        {
            "type": "agent_toolset_20260401",
            "default_config": {"enabled": True, "permission_policy": {"type": "auto"}},
            "configs": [
                {"name": "web_fetch", "enabled": False},
                {"name": "web_search", "enabled": False},
            ],
        },
    ],
)

session = client.beta.sessions.create(
    agent={"type": "agent", "id": agent.id, "version": agent.version},
    environment_id=environment.id,
    async_tools={"type": "enabled"},
)
print(session.id, session.status)
```

In this Python SDK code, `environment` comes from `client.beta.environments.create`. The returned session exposes `session.id` and `session.status`. If the demo reaches production, the agent call moves to setup and its ID is reused.